**Q: Our lead engineer always tunes from the bottom: weakest Claude model, low effort, climb until the eval passes. What breaks?**

The first failure does. In a grid of model tiers (rows) against effort levels (columns), that starting cell is the bottom-left corner, and a miss there has two possible remedies: a stronger tier or more effort. The failed result doesn't say which is the better route, so you have to pay for both probes before choosing.

The top-left corner, the highest cost-plausible new-generation tier at low effort, has no such fork. A pass drops the rest of that row and sends you down a tier. A fail lets you presume lower tiers also fail at that effort, so you step right. Each outcome prunes in its own direction.